Data that a Claude Platform workspace already holds remains under Anthropic's key when you bring in your own key from Azure Key Vault. For that reason a fresh workspace is the preferred starting point for customer-managed encryption keys (CMEK), and new or old, the workspace has to be one that retains data. Claude Enterprise organizations have another thing to review in advance, which is the set of features that CMEK disables or alters.